Addition, in the vocabulary of an eval-driven Claude cost-reduction search, means placing a cheap helper model alongside a strong lead model. It does not reduce cost. The lead has to consume whatever the helper produces, and doing so costs it roughly an order of magnitude in its own tokens. The arrangement that does save money is substitution, where the cheap model takes over and performs the work instead of the strong one. The figure reflects representative benchmark evals and should be re-measured on the app's own eval.